To draw a halo around the cursor, a data visualization engineer needs the distance from each pixel to the pointer. She's writing the TypeScript shader file of a Claude Code mod, a plugin that animates the backdrop of the Desktop app's Code tab, and her editor treats `pixel.point - pointer.at` as a single number. The subtraction does what she wants: it subtracts the x and the y of the two positions, in points. Only the type is a plain number, so she wraps the result in `vec2()` to mark it as a position again before measuring it.

```typescript
for (const pointer of pointers) {
  const near = smoothstep(200, 0, length(vec2(pixel.point - pointer.at)))
  light = max(light, near * near)
}
```

`length`, `vec2`, `smoothstep`, `max` and `pointers` are imported from `claude-code/shader`. The `Shader` element that runs the file requires Claude Code v2.1.326 or later in the Code tab.